When a household's alternative investments span more than one of iCapital, Addepar and CAIS, the advisor is told which platform supplied each figure. The advisor also sees how each platform's data pull went, reported as `OK`, `NOT CONNECTED`, `NOTHING FOUND` or `PARTIAL` above the position table. For a liquid platform not named as book of record, the entry says "not read — [system] is the book of record". That list of platforms and statuses is the Sources line required by the /alts-brief skill in Anthropic's Claude for Financial Advisors plugin.